Writing test fixtures for an insurance broker's access-overview page, a developer needs a realistic mock of the call that lists the teams in the company's Claude organization. Her guessed version nests whole role objects inside each team.

The real response of the Admin API's `GET /v1/organizations/rbac_groups`, for Claude Enterprise, carries only role IDs:

```json
{
  "data": [
    {
      "type": "rbac_group",
      "id": "rbac_group_01UvWxYzAbCdEfGhIjKlMn",
      "name": "Engineering",
      "source_type": "direct",
      "role_ids": ["rbac_role_01CdEfGhIjKlMnOpQrStUv"],
      "created_at": "2026-03-18T10:01:42Z",
      "updated_at": "2026-05-02T08:55:09Z"
    }
  ],
  "has_more": false,
  "next_page": null
}
```

The top level holds `data`, `has_more` and `next_page`. Every group has `type: "rbac_group"`, an `id` starting with `rbac_group_`, a `name` and two timestamps, `created_at` and `updated_at`. Entries in `role_ids` start with `rbac_role_`. The `source_type` is `direct` for groups the enterprise created itself and `scim` for groups provisioned by an identity provider. The live call requires the `read:rbac_groups` scope.